A bootcamp instructor is preparing a class exercise in which Claude controls a web browser from Claude Code. He wants one line that thirty students can paste without an install question interrupting the setup.

The line registers the Playwright MCP server, a local program that gives Claude a browser through the Model Context Protocol:

```bash
claude mcp add playwright -- npx -y @playwright/mcp@latest
```

Students run it in the terminal, outside a `claude` session. Claude Code runs everything after `--` to start the server, and the `-y` option tells `npx` to install the package without prompting. Each student needs Node.js 18 or later for `npx` to run it. The command prints a confirmation like `Added stdio MCP server playwright with command: npx -y @playwright/mcp@latest to local config`, followed by a `File modified:` line naming the file it wrote.